**Logging the speed of a streamed response after a fallback**

A log that records "fast" for a streamed Claude API response may be describing only how the stream began. When a refusal causes a fallback model to take over partway through, no response field shows whether that model ran fast or standard. The value your log captured was set at the first event and kept from then on. It comes from `usage.speed`, the field to read for which speed ran.